**I thought any remote session in Claude Desktop could be pointed at a different directory. Is that true for my SSH sessions?**

The capability comes with a condition. As shipped in the week of December 14–18, 2026, Claude Desktop lets you move an SSH session or a WSL (Windows Subsystem for Linux) session to another folder when that session has no worktree. There are two ways to make the move. One is the Change folder… option, and the other is this command:

```
/cd
```

Anthropic's announcement, dated Dec 19, 2026, covers only SSH and WSL sessions without a worktree.